Gap-surfacer, the skill in Anthropic's regulatory-legal plugin that tracks gaps between regulations and company policies, gives non-lawyer users a reason for its attorney check. It states that certifying compliance, or closing a gap as resolved, has legal consequences. Two are named: the certification "can be used against the company if it's later shown to be wrong," and "premature closure leaves exposure unaddressed." The plugin lives in the claude-for-legal GitHub repository.